`file.media_type` and `file.size_bytes` are approximate descriptions of an upload in an Inference hooks file frame, the request sent to a Claude Enterprise organization's AI security server under beta file checks. The media type is best effort: Anthropic reads it from the file's bytes where possible, falls back to the caller's claim, and uses `application/octet-stream` when neither gives a type. The size is an integer or null. It can be a caller-reported number, and it's `null` when Anthropic doesn't know the size as it sends the frame.